**Anthropic.Bedrock 1.1.2: lower memory use and a signing caveat**

Version 1.1.2 (2026-12-09) of the Anthropic C# SDK's Anthropic.Bedrock package allocated less memory for large image and PDF requests. Request bodies stopped escaping `+`, `<`, `>`, `&`, `'`, backticks and most non-ASCII text as `\uXXXX`. The JSON kept the same meaning. The change mattered for a custom implementation of `IAnthropicBedrockCredentials`, which from then on saw non-ASCII UTF-8 bytes. An implementation that hashes the body as ASCII text produces a wrong signature for requests containing such characters.